`--scope "org:admin"` is the fallback for `--admin` in the `ant` CLI's admin sign-in for the Claude Platform Admin API. It applies when the login fails with `This organization doesn't allow signing in without an API key`. The token it yields can manage the organization, but it can't call Claude.

```bash
unset ANTHROPIC_API_KEY
ant auth login --profile admin --scope "org:admin"
export ANTHROPIC_AUTH_TOKEN=$(ant auth print-credentials \
  --profile admin --access-token)
```